**Advisor input tokens keep climbing as my session goes on. Is that a bug?**

It's how consultations work. Whenever the primary thread of a Claude Managed Agents (beta) session consults its advisor model, the platform sends the advisor everything in the primary thread's conversation up to that point. Near the start of a session that history is short. After many turns it has grown, so a late consultation takes more input tokens than an early one. The agent doesn't send this input itself, because the platform composes it. To follow the growth, compare the usage on successive advisor threads, each named `anthropic.advisor`, or watch the session's usage totals, which include consultation tokens.